**After an upgrade, does the old claude.ai project ID stop working with the tag endpoints? I've got it hard-coded in three places.**

It keeps working. An upgrade archives the classic project and creates a second project, in the new projects experience, with its own ID, and the project tag endpoints (beta, header `ce-project-tags-2026-10-09`) accept either ID. This is also why an archived classic project might simply be one that was upgraded. Still, update those three places if they tag current work. New work runs in the upgraded project, and a tag set with the classic ID after the upgrade stays on the classic project without reaching the upgraded one.